**Comparison: what the pia-generation skill does and what it leaves to others**

The pia-generation skill belongs to the privacy-legal plugin in Anthropic's claude-for-legal repository. It writes a Privacy Impact Assessment (PIA) for a new feature, product or processing activity. The skill names three jobs that it does not perform.

| Area | What the skill does | What it does not do | Where the rest lies |
|---|---|---|---|
| Approval | Drafts the PIA and routes it for sign-off | Approve the processing | A human signs the PIA |
| Regulator document | Produces the internal assessment | Write a DPIA for a supervisory authority | That is a more formal document with specific regulatory requirements |
| Mitigation | Describes what needs mitigating | Design the mitigation | Engineering designs the fix |

**Approval.** Running the skill never amounts to approving the processing under review. The signature on the PIA comes from a person.

**Regulator document.** A DPIA, in the skill's usage, is the impact assessment that goes to a supervisory authority. The skill calls it "a more formal document with specific regulatory requirements" and says of its own product, "This is the internal assessment." A separate gate covers submitting a DPIA to a regulator: a user whose configured role is Non-lawyer is asked whether an attorney has reviewed it, and the skill does not proceed without an explicit yes.

**Mitigation.** The skill states the problem that has to be addressed and stops there. Working out the fix is engineering's task, although the skill does hand the product team a conditions list with owners and deadlines.